A puzzle-hunt organizer wants the answer booklet locked so that teams can open it only after she announces the password. The `pdf` skill in the research-agent demo of the anthropics/claude-agent-sdk-demos repository adds password protection with pypdf, a Python PDF library. The encryption call sits on the writer, so the pages are first copied from a `PdfReader` into a `PdfWriter`.

```python
from pypdf import PdfReader, PdfWriter

reader = PdfReader("input.pdf")
writer = PdfWriter()

for page in reader.pages:
    writer.add_page(page)

writer.encrypt("userpassword", "ownerpassword")

with open("encrypted.pdf", "wb") as output:
    writer.write(output)
```

Argument order matters in `writer.encrypt("userpassword", "ownerpassword")`: the user password comes first and the owner password second. The call is made after all pages are added and before the file is written, so `encrypted.pdf` is saved with both passwords set.